A QA team at a photo-software company tests two products: an installed desktop editor and a web gallery. They want Claude to operate each one as a person would, and they need to know which tool goes with which.

For the installed editor, the computer use tool fits. It takes screenshots and controls the mouse and keyboard in a desktop environment. For the gallery, the browser use tool fits, because it navigates, reads and interacts with webpages in your own browser environment.

Both are Anthropic-schema client tools on Claude Platform. Anthropic publishes their schemas and trains Claude on them, but the team's application still runs each call. Claude issues a `tool_use` block, the application performs the action on the desktop or in the browser, and it reports back with a `tool_result`.